**`onUserVideoStatusChanged`: where to subscribe to video**

`onUserVideoStatusChanged` is the `IZoomVideoSDKDelegate` callback in which an app built on the Zoom Video SDK for Windows should subscribe to a user's video. The Zoom plugin's Delegate Methods Reference marks this as important and warns against subscribing in `onUserJoin`, which is meant for tracking new users. The callback receives a video helper and a list of users.

```cpp
void onUserVideoStatusChanged(IZoomVideoSDKVideoHelper* helper,
                              IVideoSDKVector<IZoomVideoSDKUser*>* userList) override {
    // IMPORTANT: Subscribe to video here, not in onUserJoin
}
```